**Where a Slack channel's Claude settings can come from**

A value such as the default model can be stored on the channel itself, on the workspace containing it, or, most broadly, in the organization's Slack defaults. An extra level is possible for a channel shared across an Enterprise Grid, and for a code channel, which is one started from a parent channel. In the Claude Tag API (beta, Claude Enterprise only) these are the setting levels, and each level is also called a Claude Tag scope.